An API-side probe is a test run through the Claude API itself to check a claim about caching behavior. It is needed whenever a report from a first-party product surface says that the prompt cache is kept under some condition. Such reports do not transfer to API customers, because the serving path differs between those products and the API.